# If-then card: surprises while deleting an EFS storage destination

Keep this card open when you retire a **Draining** Amazon S3 bucket, one that a workspace formerly used as customer-owned storage for Enterprise Frontier Safeguards (EFS, in beta). The Console steps apply to Claude Platform. The control is **Delete** in the row's menu under **Storage destinations** on the Claude Console's Data retention page, and the delete is irreversible.

**If `slab/` or `media/` still has objects soon after the last data was sent,** wait. Most of it leaves by itself a few days after the retention period for that data ends. Deleting sooner costs you data, with no warning from Anthropic.

**If objects outlast that wait,** delete them and leave the version ID out of the request.

**If the Console refuses the delete,** read its message, which states the reason.

**If your organization can't delete the destination,** speak with your Anthropic account team first, and leave Anthropic's access in place until you have.

**If the row is still listed a few minutes later,** open its menu and select **Finish deleting**.

**If an hour passes and the row remains,** contact your Anthropic account team.

**If the row has disappeared,** remove Anthropic's access. You can delete the bucket after that.

**If you find files in the bucket afterward,** nothing went wrong. Deleting a storage destination doesn't touch the bucket's contents, so Transcripts, Safety Cases, and your team's responses can still be there. Whoever has access to both the bucket and its key can read them.

**If someone wants the bucket for customer-owned storage again,** empty it beforehand, including earlier versions of its files.